**I found a GitHub repo called `anthropic-sdk-csharp`. Is it really Anthropic's, and is there a matching one for PHP?**

Check the owner in the URL. Anthropic's C# SDK is hosted at `anthropics/anthropic-sdk-csharp`, and it launched in beta on September 8, 2025. A PHP SDK exists too, and it came out earlier, launching in beta on August 27, 2025 at `anthropics/anthropic-sdk-php`. The full addresses are:

```
https://github.com/anthropics/anthropic-sdk-csharp
https://github.com/anthropics/anthropic-sdk-php
```

Both SDKs were beta releases on their launch dates, and both repositories sit under the `anthropics` account on GitHub.